# How to have Claude act on artifact comments in Claude Code

An artifact is a live web page that Claude Code publishes from a session to claude.ai. Colleagues can leave comments on it, and Claude can read and answer them. You need Claude Code v2.1.221 or later, and sharing an artifact within an organization is available on Team and Enterprise plans.

**1. Let people comment.** Open the artifact in your browser, open its share dialog, and give people in your organization the **Commenter** role.

**2. Get the comments to Claude.** There are two routes. You can ask from your session by giving Claude the artifact's URL:

```text
Read the comments on https://claude.ai/code/artifact/5fbea6f3-... and make the changes the commenters ask for.
```

You can also work from the page itself. In a thread, send a comment with the **Send to Claude** checkbox selected, or mention `@claude` in a comment. Both actions activate the thread. Sending a comment to Claude is limited to people who can edit the artifact.

**3. Activate every thread you want answered.** Claude can reply to or resolve a thread only if you activated it. A thread that nobody activated remains open until a person resolves it on the page.

**4. Check the attribution.** Replies that come from your session carry your name. People reading the thread see them labeled `Claude · via <your name>`.

One version condition applies to reading: on Claude Code versions before v2.1.326, feature-flag fetching must be on for Claude to read or watch comments.